**Q: We're about to send our MCP server to the Anthropic Directory. Is there anything we're supposed to check first?**

Yes. Anthropic's build-mcp-server skill, in the mcp-server-dev plugin, puts a pre-submission checklist between testing in Claude and submitting to the Anthropic Directory. The checklist covers four areas: the read/write tool split, required annotations, name limits and prompt-injection rules. For the criteria themselves, the skill points to Claude's connector review page at https://claude.com/docs/connectors/building/review-criteria. Running the checklist is step two of the skill's Phase 6, "Test in Claude and publish", and submission follows as step three.